If zero data retention (ZDR) is a requirement for an agent workload, where the sandbox runs matters. The only ZDR exception for Claude's beta agent-session feature applies when two conditions hold together: the deployment is self-hosted, on infrastructure the developer operates, and it falls under Legacy ZDR. Sandboxes created from a `type: cloud` environment fail the first condition. Such a workload cannot obtain ZDR from Claude Managed Agents cloud sandboxes.